**What do I need to get the side-by-side diff panel in Claude Code?**

The diff panel, which `/diff` opens beside the conversation, has four requirements:

- Fullscreen rendering is active.
- You're working in a git repository.
- Your terminal is at least 110 columns wide.
- You're running Claude Code v2.1.287 or later.

All four have to be met. If you're on the classic renderer, `/diff` opens the diff dialog above the prompt instead of the panel. The 110-column figure is the minimum for using the panel. Having it open automatically when Claude starts editing files, before you've ever opened it yourself, takes at least 144 columns.